A data engineer named Wen wants Claude to work in the analytics team's Slack channels and, later, to reach the company's data warehouse. The warehouse accepts connections only from approved IP addresses, and the kickoff demo is next week.

Claude Tag is the feature for this: it is Claude working in a team's Slack channels, on Team and Enterprise plans, and it gets access to tools like a data warehouse after setup. The IP restriction is the part that could delay Wen. When any of an organization's services restrict traffic by IP, the Claude Tag network requirements request should go to the network team early.

The reason is lead time. An IP allowlist is the list of addresses that a service accepts traffic from, and in many organizations a change to it takes days to approve. Wen should file the request now, before the Owner begins setup.